**Deciding who should reach a Claude project**

Visibility and sharing features for Claude projects exist on Team and Enterprise plans. Three questions settle the setup.

*Should the whole organization use it?* If so, choose Public when creating the project, which lets everyone in the organization view and use it. This route assumes that public projects are enabled, since an organization can have them disabled. If not, choose Private. The "Only people invited" setting leaves you as the only user with access by default, and chats, project knowledge, and artifacts stay inaccessible to others until you explicitly invite them.

*Is the audience a few individuals or an existing group?* Individuals can be invited on either plan. Sharing with a group requires Enterprise and is currently in beta. It suits a changing audience because access tracks membership: later joiners gain it automatically, leavers lose it unless they have access another way, and deleting the group removes its access. An admin must first turn on "Share projects with this group" in the group's visibility settings. You then click "Share," type the group name in "Add people or groups," select the result that carries a group icon and the label Group, choose a permission level, and click "Share." A newly visible group may need a few minutes to show up in the picker, and access changes may need up to five minutes.

*Will they change the project or only use it?* Grant "Can view" to people who need to see contents, knowledge, and instructions and to chat in the project without editing it. Grant "Can edit" to those who should modify instructions and knowledge, update member settings, and actively contribute.